**Review checklist: four routing mistakes in Zoom integration plans**

The partner-built Zoom plugin for Claude, published in `anthropics/knowledge-work-plugins`, includes a reference skill named `zoom-general` whose "Hard Stop" routing matrices and guardrails say what to avoid. A plan for a Zoom integration can be checked against them.

- [ ] **The user asked to embed a meeting, and the plan hands out a link.** A REST-only `join_url` flow is the forbidden route for embedding a Zoom meeting in an app's UI. The correct skill is `zoom-meeting-sdk`, and once a user asks for SDK embed or join behavior the work remains in the SDK path.

- [ ] **The Video SDK is on the wrong side of the line.** `zoom-video-sdk` is reserved for a user who is building a custom session product rather than a Zoom meeting. The reverse error counts too: a custom video UI or session app should not be routed to Meeting SDK or to REST meeting links.

- [ ] **An agent task has been forced into raw REST.** Where an AI agent selects tools dynamically, or AI tools have to interoperate across platforms, the route is `zoom-mcp`, the plugin's skill for MCP (Model Context Protocol). The stated reason is that MCP is optimized for dynamic tool discovery and agentic workflows, so AI-agent tool orchestration should not get REST-first routing.

- [ ] **The architecture provisions a custom MCP endpoint for each tenant.** The skill says not to design this. Its explanation is that Zoom MCP endpoints are shared at instance/cluster level.